The cookbook-audit skill in the anthropics/claude-cookbooks repository has a Prerequisites & Setup checklist for cookbook notebooks. A notebook should clearly list the required knowledge and the required tools, such as the Python version and API keys. On the code side, it should use `%%capture` for pip install to suppress output, use `dotenv.load_dotenv()` and not `os.environ`, define a `MODEL` constant at the top, and group related installs in a single command.